Approaching a top-priority acquirer requires knowing who decides, whether that is the CEO, the Corp Dev head or a Partner. It also requires knowing whether there is an existing relationship, a cold outreach or a need for an introduction, what preferences or constraints the buyer has on size, geography or structure, and which channel suits the approach best. These details are gathered for each Tier 1 buyer, the group contacted first, in the contact-mapping step of the buyer-list skill in the anthropics/financial-services Investment Banking plugin.